# How to Put the Claude App in Light or Dark Mode

The Claude app controls light and dark mode through a setting called Theme. Changing it takes a few clicks once you are signed in.

1. Log in to your Claude account.
2. Find your initials or name in the lower left corner and click there.
3. Go to Settings > Appearance. If your app shows the older Settings layout, go to Settings > General instead.
4. Look for Theme and select one of the options next to it.

Theme has exactly three options:

- System
- Light
- Dark

Pick Dark for dark mode and Light for light mode.

## Which Settings page to open

The page that holds Theme depends on which Settings layout you have. Appearance options, including the theme and the fonts, are grouped under Settings > Appearance. The older Settings layout keeps them under Settings > General. Someone following these steps alongside a colleague may therefore open a differently named page and still end up at the same Theme setting.

## Adjusting the sidebar as well

People tidying up how Claude looks often want to get rid of the sidebar too. Completely disabling it is not currently possible. What you can do is close it: click the button at the top left of the sidebar. That same button both opens and closes the sidebar.